Raj joined a new company, signed in to Claude Code, and approved a hook that came from his organization's centrally delivered configuration. A hook is a script that Claude Code runs at a specific point in a session. Later, while tidying his home directory, he found an unfamiliar file and wanted to know what it records.

The file is `~/.claude/remote-settings-consent.json`. It holds a per-organization or per-gateway hash of the server-managed settings that need approval, such as hooks. It covers both the settings that you approved and those that Claude Code applied without asking.

Raj shouldn't expect it to age out. The retention sweep, Claude Code's cleanup of files older than `cleanupPeriodDays`, doesn't remove it, and Claude Code keeps it until you delete it. The cached settings themselves are in a separate file, `~/.claude/remote-settings.json`.